**Is it `client.messages.create` or something else for attaching an MCP server after the user's first message? Python.**

Call `client.beta.messages.create`, since adding an MCP connector server mid-conversation is in beta on the Claude Messages API. Leave existing tools in `tools`, and put the system message after the user turn:

```python
client = anthropic.Anthropic()

response = client.beta.messages.create(
    model="claude-opus-5-6",
    max_tokens=1024,
    betas=["inline-tools-2026-09-15", "mcp-client-2026-09-15"],
    mcp_servers=[{"type": "url", "url": "https://mcp.example.com/calendar",
                  "name": "calendar", "authorization_token": "YOUR_TOKEN"}],
    tools=[{
        "name": "get_weather",
        "description": "Get the current weather for a location.",
        "input_schema": {
            "type": "object",
            "properties": {"location": {"type": "string", "description": "City name"}},
            "required": ["location"],
        },
    }],
    messages=[
        {"role": "user", "content": "What is on my calendar tomorrow?"},
        {"role": "system", "content": [{
            "type": "tool_addition",
            "tool": {"type": "tool_definition",
                     "definition": {"type": "mcp_toolset", "mcp_server_name": "calendar"}},
        }]},
    ],
)
```

The `mcp_server_name` matches the `name` given in `mcp_servers`, where the URL and token stay. `get_weather` remains untouched, and the calendar's tools become available from the system message onward.